**Claude Science plugins: getting Claude to use them**

The Claude Science plugins (beta) are used when Claude decides to use them, so a reply may come back without them. Naming the feature in your message helps, as in "Use Claude Science to compare these two groups." If you added the **Claude Science** plugin, ask for it in a new chat. Also select **+** in the message box, and if **Science** is listed there, select it before you send your first message.